**The `timeout` field on Claude Code hooks**

The `timeout` field sets how long a Claude Code hook can run. Its default depends on the hook type: command, HTTP and MCP tool hooks get 600 seconds, prompt hooks get 30 seconds, and agent hooks get 60 seconds. Several events have defaults of their own. `UserPromptSubmit`, `Interrupt`, `PreModelSwitch` and `PostModelSwitch` use 30 seconds. `MessageDisplay` uses 10 seconds. Hooks on `SessionEnd` share a single budget of 1.5 seconds.